**Claude Code and Cowork before the HIPAA configuration is applied**

Cowork is available but not covered by the Business Associate Agreement (BAA) in a HIPAA-enabled Claude Enterprise organization until the Primary Owner applies the HIPAA configuration for Claude Code and Cowork. During that period, Claude Code is covered only with zero data retention (ZDR) enabled, and ZDR is available on qualified accounts only. Without ZDR, Claude Code is also available but not covered. Protected health information (PHI) must not be used with a product that isn't covered.